The config format that a parking-app company invented has an "any port" checkbox, and a developer must translate it into rules about where Claude may connect. Those rules are domain entries in the Claude Tag API, which is in beta and limited to Claude Enterprise organizations. The `ports` field in `match` lists port numbers from 1 to 65,535.

For a block entry the checkbox translates directly, because `null` means every port:

```json
{"match": {"hosts": ["old.example.com"], "ports": null}, "action": {"type": "block"}}
```

Omitting `ports` when adding a block entry gives the same coverage. An allow entry has no equivalent, since its ports must be a list, and omitting the field gives it `443`. The developer therefore hides the checkbox on allow rules. In an environment that Anthropic hosts, an allow entry also can't open HTTPS on any port other than 443, whatever the list holds.